**Who are the regular users?**

Amara leads a rollout of Claude in Word and Excel at a university press on Claude Enterprise. She wants to invite the most active staff to mentor others, and her sign-up spreadsheet is out of date.

With Office agents exporting to a custom OpenTelemetry collector, the `agent.query` span, one root record per user turn, carries these identity attributes:

| Attribute | Meaning |
| --- | --- |
| `user.email` | User's email address |
| `user.account_uuid` | Claude account UUID |
| `user.bucket` | Deterministic hash bucket (SHA-256 of email, mod 30) |
| `organization.id` | Claude organization UUID |
| `org.rate_limit_tier` | Claude subscription tier |
| `org.type` | Claude organization type |

Counting `agent.query` spans per `user.email` gives Amara her list. All six attributes are claude.ai-only, so they are populated only when the user signs in with a Claude account. They are absent on Amazon Bedrock, Google Vertex AI and gateway deployments.